**How many ways can an agent pick up Skills in Managed Agents?**

*Designing our setup now and want to see the options before I commit to one.*

There are two. The first attaches Agent Skills to the agent: you list them in the agent's `skills` array. The second goes through the session: you mount a GitHub repository on the session and load the Skills from that repository. One route is part of the agent's definition, and the other depends on what is mounted for the session. Neither uses `container.skills`, which is the Messages API mechanism. Skills in Managed Agents are available with all models on the Claude API, Claude Platform on AWS and Claude Models on Google Cloud (Anthropic managed).